**Changing a Primary Owner's seat tier as a tenant administrator**

Unless the organization manages its own billing account, a tenant administrator can move its Primary Owner to another seat tier, an ability that Claude for Government added in release 2026.11.12.1. The Compliance API logs the change as `user.seat_tier_changed`. If the tenant administrator who acted isn't among that organization's Primary Owners, the activity includes:

```
by_tenant_admin: true
```